Every participant in a meeting can see what a Zoom app draws through the Layers API, whichever of the two modes it uses. The modes differ in where the content appears. Content that fills the entire meeting view for all participants comes from immersive mode. An overlay that everyone sees only on one person's video, namely the video of the user running the app, comes from camera mode. The partner-built Zoom plugin in `anthropics/knowledge-work-plugins` describes visibility this way in its camera mode example.